# Design note: a web-page summarizer and the package manager flag

**Context.** Our agent on Claude Managed Agents (beta) reads public web pages and writes summaries inside a cloud sandbox with `limited` networking, the mode that restricts outbound traffic to approved hosts. Its environment specifies no `packages`. Someone suggested turning on `allow_package_managers` in case it proves useful.

**What the flag does.** `allow_package_managers` (`allowPackageManagers` in Java and PHP, `AllowPackageManagers` in C# and Go) is `false` by default. Set to `true`, it opens public package registries and code hosts beyond `allowed_hosts`, from a list that Anthropic maintains and can change. The list includes:

- Code hosting: `github.com`, `api.github.com`, `codeload.github.com`, `raw.githubusercontent.com`, `objects.githubusercontent.com`, `release-assets.githubusercontent.com`, `gitlab.com`, `bitbucket.org`
- Containers: `registry-1.docker.io`, `auth.docker.io`, `production.cloudflare.docker.com`, `download.docker.com`, `ghcr.io`

**Why that matters here.** Access is decided per host, and the operation is not considered. Once a host is allowed, the sandbox can send it any request with whatever credential the command supplies, uploads such as `git push` and package publishing included. Go's module services, `proxy.golang.org` among them, are the exception, since they take only some `GET` and `HEAD` requests. Fetched web content is untrusted input, as are repository files and third-party tool output. A successful prompt injection, meaning instructions planted in such content, could use an allowed host to copy files out of the sandbox.

**Decision.** Because the environment has no `packages`, `allow_package_managers` stays `false`, and `allowed_hosts` names only the hosts the agent needs. We also set the `bash` tool's permission policy to `always_ask`; `auto` is the other setting that reduces this risk.